A salesperson who wants to ask Claude about a particular deal, a recent call or an objection that came up needs Claude to have access to that sales information. The Claude marketplace lists a plugin for this purpose called Claap. By Claap's own description, such questions get an answer with its sources in a matter of seconds, because the plugin places the user's sales context inside Claude.